An IT administrator added a setting to his company's bootstrap server so that the desktop app would stop sending its own programs to remote SSH machines. Nothing changed, and he could not find the option in the Admin Console either.

The key he wanted, `sshHostProgramsPreinstalled` in Claude Desktop on 3P (third-party deployments), is labeled MDM only. It belongs in an MDM (device management) profile or the local configuration file. The app ignores it when it arrives in a bootstrap server's response, and the Admin Console does not offer it.

Before moving it into device policy, he should plan for three effects. Placed in Windows machine policy, the key hides all user policy. Switching it on or off interrupts work in progress. And when no device policy can be read, the app may still upload its programs to the SSH host.